An architecture review for a voice-ordering kiosk at a fast-food chain compares calling the Claude API directly with using Claude Platform on AWS. The draft design depends on fast mode, and the reviewers ask what would carry over unchanged.

The standard Claude API rate limits carry over: these ceilings on how many requests an organization can make over a defined period also apply to Claude Platform on AWS, so the traffic planning holds. Billing and limit management differ on AWS, which means the team's procedures for paying and for managing limits need a separate look.

Fast mode does not carry over at all, because it is not available on Claude Platform on AWS. The review can record that choosing AWS requires a kiosk design that works without fast mode.